**Q: Experienced user here. Two things about resumed subagents in Claude Code changed for me: one now asks for permission after another subagent messages it, and `/model` no longer seems to move them. Intended?**

Both are intended, and both came in Claude Code 2.1.327 (November 17, 2026).

First, a subagent resumed by a sibling's message was changed to follow the session's permission settings. It may now ask for permission, or be refused where nobody can answer.

Second, subagents launched without a model were changed to stay on the model they started on when resumed. That holds even after you run `/model`, so switching the session's model doesn't move such a subagent when it resumes.